Which URL and which headers does a hand-built call to the Claude Messages API use? The destination is the `/v1/messages` path on `api.anthropic.com`, written in full as `https://api.anthropic.com/v1/messages`. One header declares the JSON body, a second supplies the API key, and a third states the API version as the date `2026-10-21`. Written out, with the key held in the `ANTHROPIC_API_KEY` environment variable, they are:

```
Content-Type: application/json
x-api-key: $ANTHROPIC_API_KEY
anthropic-version: 2026-10-21
```